**Q: Legal tech news feeds for reg-feed-watcher?**

Two are listed in the source catalog for the reg-feed-watcher skill, which belongs to the regulatory-legal plugin in Anthropic's claude-for-legal repository. Artificial Lawyer, at `https://www.artificiallawyer.com/feed/`, covers legal tech and AI regulation news. LawSites, Bob Ambrogi's blog at `https://www.lawsitesblog.com/feed`, covers legal tech and also the regulation of legal AI. Both are RSS feeds that need no authentication, with URLs verified as of May 2026. The catalog classes them as secondary sources, meaning commentators rather than regulators, so their items are tagged `[secondary source]` in the digest and should be confirmed against the regulator's own publication.